To give non-English text the same room, the Claude Code 2.1.290 changelog switched the unit of a Claude Tag limit from bytes to characters: channel instructions may be 8,192 characters long, and a count next to Save on the Configure page shows the number of characters. A second addition lets an allow rule cover chosen paths rather than a whole host. Someone creating a custom connection in a Claude Tag access bundle does this by filling in an optional field called Path prefixes.